The organization webhooks endpoints, found at `/v1/organizations/webhooks` in Anthropic's Admin API, accept an Admin API key or an `org:admin` OAuth token bound either to the Default Workspace or to no workspace. A token bound to any other workspace can't use them. To get an unbound token, log in with the `ant` CLI under a new profile, request `org:admin` as the only scope, and pass the base URL:

```bash
ant auth login --profile <new-profile> --scope "org:admin" --base-url https://api.anthropic.com
```